`auth.type` names the kind of a Claude Tag Bundle credential, and it is one of the things that decide whether the credential is read-only. The Claude Tag API (beta, Claude Enterprise organizations only) can add four types: `bearer`, `basic`, `gcp_service_account_key` and `oauth2_jwt_bearer`. A credential of any other type, for example `aws_sigv4` or `oauth2_authorization_code`, is read-only. The API can read it, but updating or deleting it happens in claude.ai.